No MCP-specific well-known URI suffix exists for finding authorization server metadata. A Model Context Protocol (MCP) client implementer looking for one in the 2026-07-28 specification will find that MCP defines no application-specific suffix and relies on the standard OAuth default. That default comes from RFC 8414 Section 3.1 and is `oauth-authorization-server`, as seen in a URL such as `https://auth.example.com/.well-known/oauth-authorization-server`.